**Working on one vault credential from Python (beta)**

Reading, changing, removing or archiving a particular credential requires two IDs, the credential's and its vault's. At /v1/vaults/{vault_id}/credentials/{credential_id}, GET reads, POST changes and DELETE removes, while archiving is a POST with /archive appended. Removal answers with a `BetaManagedAgentsDeletedCredential`, and the remaining three answer with a `BetaManagedAgentsCredential`. The Anthropic Python SDK offers these on `client.beta.vaults.credentials` as `retrieve(credential_id, *, vault_id)`, `update(credential_id, *, vault_id, **params)`, `delete(credential_id, *, vault_id)` and `archive(credential_id, *, vault_id)`. The `*` means `vault_id` cannot be given positionally.

```python
archived = client.beta.vaults.credentials.archive(credential_id, vault_id=vault_id)
```